A frontend architect at an events company is sketching a diagram for a pre-join check and needs to know where the code executes and what it touches.

The probe-sdk skill in the Zoom plugin for Claude supplies an architecture model for this. The Zoom Probe SDK, with its `Prober` and `Reporter` classes, runs in the user's browser and works through three parts:

```text
User Browser
  -> Probe SDK (Prober, Reporter)
     -> Media APIs (permissions/devices)
     -> Renderer path (video tag / WebGL / WebGL2 / WebGPU)
     -> Network probing runtime (JS/WASM + domain endpoint)
```

Media APIs cover permissions and devices. The renderer path is one of four options: a video tag, WebGL, WebGL2 or WebGPU. The network probing runtime combines JavaScript and WebAssembly (JS/WASM) with a domain endpoint. The architect's diagram therefore has one browser box containing the SDK, with three branches beneath it.